**`GET /v1/skills`**

`GET /v1/skills` is the Claude API endpoint that lists the available Agent Skills. It needs no beta header.

```
GET /v1/skills
```

Agent Skills are packages of task-specific instructions and files that Claude loads when relevant, such as Anthropic's pre-built `pptx` and `docx` skills. A Messages API request selects the skills it wants in the `skills` list of its `container` parameter.